The provider block of the Anthropic Terraform provider is no place for an API key or token. Whatever you write in that block is also stored in Terraform plan files, so a secret placed there gets copied into them. For the Claude API, supply the credential through a Workload Identity Federation profile in pipelines or an `ant auth login` profile at a terminal.